**Q: I bumped effort up on a Claude model and the score rose slightly, but thinking tokens per case are the same as before. Should I try the next level up?**

No. Unchanged realized thinking tokens mean the effort dial is dead for that model family. In a model × effort cost walk, where each cell is one model at one effort level and a row holds one model's effort levels, every higher-effort cell in that row is then the same cell at a higher price. Treat the row as exhausted.

Don't credit the small score gain to effort, since one eval pass can swing several points on sampling alone. Run this check whenever you step to a higher effort: compare realized thinking tokens before and after, and credit the step only if they changed.